**Q: I'm about to build my first Zoom meeting bot with the Claude Zoom plugin. Which of its skills will I actually need?**

The Zoom plugin's meeting-bots guide lists four skills:

- **meeting-sdk/linux** covers the visible bot join flow, raw recording and raw media access.
- **zoom-rest-api** handles meeting lookup, retrieval of the OBF and ZAK tokens a bot uses to join, and optional cloud-recording settings.
- **zoom-webhooks** is optional. It matters if you want to download Zoom-managed cloud recordings after the meeting.
- **zoom-rtms** is the alternative when you need invisible media access instead of a visible participant bot.

A visible bot that records its own media draws on the first two.